`/call-prep` is a skill included in the Sales plugin for Claude Cowork. It prepares a seller for a sales call by supplying three things: context about the account, research on the people attending, and a suggested agenda. It sits alongside `/pipeline-review` in the same plugin. Where an admin manages plugins, the Sales plugin may not be available to a given user yet.